**Checking a model before pairing it with a Skill**

Support for the code execution tool is the property to verify when picking a model for document generation with Agent Skills on the Claude API. Skills depend on code execution, and the Messages API `model` field has to name a model that supports it. A developer thinking of substituting another Claude model should confirm that support first. For a known starting point, the Agent Skills quickstart requests in Python set `model="claude-opus-5-6"` and `max_tokens=16000`.